**What does `ephemeral = true` have to do with secrets in the Anthropic Terraform provider? A colleague mentioned it and I didn't follow.**

It marks the variable that should carry the secret. In the Anthropic provider (beta), secrets go into write-only arguments, whose names end in `_wo`, and each is fed from an ephemeral variable:

```hcl
variable "secret_value" {
  type      = string
  ephemeral = true
}
```

Assign `var.secret_value` to the resource's `_wo` argument and also set the matching `_wo_version` argument. When the secret changes later, change `_wo_version`, because that is how a new value gets sent. Terraform 1.11 or later is needed for write-only secrets. The exact argument names are on each resource's page on the Terraform Registry.